A genealogy site tries agent changes in a test workspace before they reach its live one. The developer switched credentials to the live workspace, reran the deploy from the same folder, and was refused.

The command is `ant apply` from the `ant` CLI (1.30.0 or later), which syncs Claude API resources with files. Its lockfile records resource IDs plus the organization and workspace they live in, and by default the command finds `claude-lock.json` by searching upward from the current directory. A lockfile whose organization or workspace doesn't match the credentials is refused.

Keep a separate lockfile for each organization or workspace, and choose one with `--lock-file <path>`, which replaces the upward search:

```bash
ant apply --lock-file locks/test.json agents/researcher.md
ant apply --lock-file locks/live.json agents/researcher.md
```

Each command has to run with credentials for the matching workspace.